**The egress requirement of `environment_variable` credentials**

`environment_variable` credentials, one of the types that a Claude Managed Agents (beta) vault can store, give the sandbox an opaque placeholder and substitute the real secret into outbound requests at egress. They require that egress to be managed by Anthropic. For that reason the type is not supported with self-hosted sandboxes, the `self_hosted` environments in which your own worker supplies and runs the file and bash tools.